**`web_search_result_location` and `search_result_location` citations**

`web_search_result_location` and `search_result_location` are two citation types that a `text` block in a Claude Messages API response can carry in its `citations` array, in addition to the document citation types.

`web_search_result_location` has `cited_text`, `encrypted_index`, `url` and `title`. Its `title` is a string of up to 512 characters, or null.

`search_result_location` has `cited_text`, `search_result_index`, `source`, `title`, `start_block_index` and `end_block_index`. Here `title` is also nullable, and the three index fields are numbers.